Whether a job reads or replaces the IP allowlist decides which credential it needs in a Claude Console organization using the Admin API (beta). An audit that only reads can run on a Console Admin API key, on an `org:admin` access token, or on a personal or service account key that has no workspace scope and is linked to an admin-role account. A job that writes a new list cannot use those keys and must authenticate with an access token.